Lars maintains an agent that books freight slots at a port. He has batch pruning of old screen captures working but doesn't know which numbers to start with or how to tell whether they suit his workload.

In "Best practices for computer and browser use with Claude" (May 13, 2026), Anthropic suggests starting defaults for its cache-aware rolling buffer: `keep_n = 3`, the recent screenshots kept at full resolution, and `interval = 25`, the batch replaced with placeholders at once. Both are tunable. Raising the interval means fewer prune events and better prompt cache efficiency, but it leaves a larger tail of full-resolution screenshots in context and so uses more tokens. Anthropic advises measuring cache hit rate and total input tokens on a representative trajectory and adjusting from there.